Crossword editors use an internal app that must save each proposed clue through a function call. The developer picked Claude Opus 5 (`claude-opus-5`), required the call, and copied a request template that includes `thinking: {type: "enabled"}`. The request failed.

The model isn't the problem. Forced tool use, which means a `tool_choice` type of `tool` or `any`, is accepted by Claude Opus 5 and by other Claude models, apart from Fable 5.2 and 5.1, Mythos 5.2 and 5.1, Opus 5.6 and 5.5, and Sonnet 5.6 and 5.5. Those eight return a 400 error whatever the thinking settings.

The copied setting is the cause. It turns on manual extended thinking, which returns an error when combined with a forced call. Adaptive thinking does work with forced tool use. Either way, Claude Opus 5 skips thinking on a forced call, so removing the manual setting from this request resolves it.